**Can each Claude Managed Agents conversation get its own CPU and memory caps and its own network rules, or does everything share one box?**

It doesn't have to be shared. With self-hosted sandboxes you can pick the sandbox-per-session pattern, where every session starts in a fresh sandbox, and that sandbox can be given a separate filesystem, separate resource limits, and separate network controls. This is one of several deployment patterns for self-hosting, so compare it with the others before you commit. Keep in mind that Managed Agents is still in beta on both the Claude API and Claude Platform on AWS, and its beta header is `managed-agents-2026-04-01`.